**Sustaining Momentum in a Claude Enterprise deployment**

Sustaining Momentum is the part of Phase 4 (Scaling Adoption) that keeps a Claude Enterprise deployment healthy over the long term through internal ownership and feedback loops. The feedback comes from periodic user surveys, champion roundtables, and usage analytics reviews, which surface what is working and what needs attention. Training materials are refreshed quarterly to reflect new features and lessons learned. Claude onboarding is incorporated into the organization's standard new hire orientation.